**Q: We run our own authorization server and connected it to Claude Tag. Claude now reports a 502 `injection failed`. Where's the actual cause recorded?**

Check your own server's log for the `POST` to the token endpoint. For an authorization server connected through Claude Tag's federated agent access, an HTTP 502 beginning `injection failed ("<connection name>")` most often means your server answered the grant with an error. Claude's reason doesn't say why the exchange was refused, so that log entry is where to look up the refusal. Fix the configuration it names. Allow for log delivery delay before concluding that no attempt reached your server.